When the spend CSV, the Claude Enterprise Analytics API, and the Compliance API are all out of reach, a developer may have no way to obtain a classic claude.ai project's ID for the beta project tag endpoints. A classic project is one that isn't in the new projects experience. The practical step is to ask someone with the ability to edit the project, who can tag it directly in claude.ai.